**Writing a manual tool loop for the Claude Messages API**

*I'm new to tools. Claude asked to call my function and then the response just ended. What do I send next, and how do I know we're done?*

A `stop_reason` of `tool_use` means Claude is calling a tool. Run it, append Claude's content as an assistant message, append your results as a user message, and call again. In this basic Python loop, any other stop reason makes the response final. `execute_tools` is your own function.

```python
def complete_tool_workflow(client, user_query, tools):
    messages = [{"role": "user", "content": user_query}]

    while True:
        response = client.messages.create(
            model="claude-opus-5-6",
            max_tokens=1024,
            messages=messages,
            tools=tools,
        )

        if response.stop_reason == "tool_use":
            tool_results = execute_tools(response.content)
            messages.append({"role": "assistant", "content": response.content})
            messages.append({"role": "user", "content": tool_results})
        else:
            return response
```

Async tools aren't supported by this loop.